Priya runs a small design studio and is building an assistant that helps clients settle on a look for their website. In her first version, Claude asks "Which palette do you prefer?" and lists names such as "Warm Earth" and "Cool Slate". Her clients keep replying that they can't picture the difference.

The Claude Agent SDK's `AskUserQuestion` tool, which Claude uses to ask clarifying questions, supports HTML previews for this problem. Normally the user answers by choosing from text labels. With previews, options include a rendered HTML fragment, so the user sees the choice before making it.

A working TypeScript example is the AskUserQuestion HTML previews demo, found under `ask-user-question-previews` in the anthropics/claude-agent-sdk-demos repository. It runs a branding assistant that shows options as sample UI, color swatches and type specimens, and Priya can study it as a model for her own app.